Over several months, a platform engineer has attached Claude Code to the issue tracker, the monitoring stack, two databases and a deployment system. One morning this message appears:

```
MCP tools exceed the API's limit
```

His first idea is to keep a checklist of integrations to unplug by hand before each task. The Claude Code feature to configure for this message is tool search. MCP (Model Context Protocol) is the open standard through which those integrations supply tools to Claude Code, and the message says that his MCP tools go beyond what the Claude API allows. It differs from `N tools left out` beside a server in `/mcp`, which concerns tools with input schemas that the API would reject. For `MCP tools exceed the API's limit`, the tool search configuration is where he should work.